The cheapest virtual machine in a student's budget has a single CPU. He is prototyping a flashcard generator and wonders whether a local agent server rules that machine out.

The Docker Compose stack for self-hosted Claude Managed Agents expects a host with at least two CPUs, either x86-64 or Arm. A smaller host has one adjustment: set `CMA_SANDBOX_CPUS` to the host's CPU count when creating `.env`, the file beside `docker-compose.yml` that holds the stack's secrets. For his one-CPU machine, he adds this line alongside the other values:

```text
CMA_SANDBOX_CPUS=1
```

If he later moves to a host with two or more CPUs, that host meets the requirement without this adjustment. The Compose stack is for development on either machine, and because agent tools run in containers on the host, it should hold nothing that he needs to protect.